**Q: Any Claude course that teaches how to test whether my prompts are actually good?**

The topic you want is called prompt evaluation, often shortened to "evals". The Claude Academy course "Building with the Claude API" gives it a whole section, titled "Prompt evaluation". Its six lessons are "Prompt evaluation", "A typical eval workflow", "Generating test datasets", "Running the eval", "Model based grading" and "Code based grading". Grading therefore gets two separate lessons, one for the model based approach and one for the code based approach. A quiz on prompt evaluation ends the section, which is the second in the course and comes just before "Prompt engineering techniques".